A failed download and endpoint security software are the two things to check when Claude Desktop on third-party (3P) opens normally but chats, tasks, and Code sessions fail to start. The download in question is either the VM workspace bundle or the Claude CLI binary, which is the agent helper. Claude Desktop fetches both from `downloads.claude.ai` whenever a device lacks the versions that the app needs. Endpoint security software means the security software running on the affected device.